`openshell sandbox exec` reads stdin to the end before it sends its request whenever stdin is not a terminal. In a script, an inherited pipe that stays open therefore blocks the command forever, and `--timeout` never fires. Redirecting stdin fixes it, and `on-work.sh` in the claude-quickstarts `openshell/` demo does so on its `pgrep` call:

```
</dev/null
```

The other `openshell` subcommands of NVIDIA OpenShell do not read stdin.